**First time with Helm. I installed self-hosted Claude Managed Agents on Kubernetes and can't work out where the server's YAML settings are supposed to live. Any traps once I find them?**

On Kubernetes, the settings file is a chart value. The server Helm chart has a value named `server.config`, and its content is the server's settings file. You edit it in your values file.

One trap is quoting. When a setting takes text and your text resembles a number or a boolean, wrap it in quotes: write `"0123"`, never a bare `0123`. Without the quotes, one of two things can happen. The server might refuse to start, which you will notice. Helm might also change the value and report no error, which is harder to spot.

Keep credentials out of `server.config`. They come from environment variables or the host's cloud identity.